# Lab exercise: one task budget, three Claude models

**Goal.** Send the same prompt to each Sonnet and Haiku model that supports task budgets on the Claude API, using the Python SDK, and compare token usage. A task budget is an advisory token allowance for Claude's full agentic loop, and the API does not stop Claude at that figure.

**Step 1: choose models.** In these two families the feature is listed for Claude Sonnet 5.6, Claude Sonnet 5.5 and Claude Haiku 5.5 only.

**Step 2: build the call.** Each Messages API request needs two things: a `task_budget` object inside `output_config`, and the header value `task-budgets-2026-03-13`. That value is a beta header, the mechanism that gives developers experimental features and new model capabilities ahead of their arrival in the standard API.

```python
import anthropic

client = anthropic.Anthropic()

for model in ["claude-sonnet-5-6", "claude-sonnet-5-5", "claude-haiku-5-5"]:
    with client.beta.messages.stream(
        model=model,
        max_tokens=32000,
        output_config={"task_budget": {"type": "tokens", "total": 30000}},
        messages=[
            {"role": "user", "content": "Plan a test suite for a URL shortener."}
        ],
        betas=["task-budgets-2026-03-13"],
    ) as stream:
        response = stream.get_final_message()
    print(model, response.usage)
```

**Step 3: vary the total.** Keep `total` at 20,000 tokens or more, because smaller values return a 400 error. A budget that is clearly too small for the work can lead any of these three models to decline the task, scope it down or stop early. Raise the total first if that happens.

**Extension.** Add an Opus model to the loop. The Claude API lists Claude Opus 5.6, 5.5, 5, 4.8 and 4.7 for task budgets, so `claude-opus-4-8` is a valid entry.